**One of three calls looks perfectly fine, but the response ended with `schema_enforcement_failed`. Run the good one and skip the rest?**

Run none of them. `schema_enforcement_failed` is a rare stop reason on the Claude API that can follow a mismatched strict tool call, meaning a call under `strict: true` whose input doesn't fit the schema or that names a client tool missing from the request. The right handling is to discard the entire response, including calls that look valid.

Strict tool use guarantees a schema-conforming `input` and a valid `name` only when the stop reason is `tool_use`, so appearance isn't a safe test. Be aware that on models later than Claude 5.5 a mismatch doesn't always produce this stop reason: the response can simply contain fewer tool calls than you expected, without an error.